**Reviewer's checklist for a draft initiation report**

This checklist applies to a draft built from the Equity Research Initiation Report Template, the file `assets/report-template.md` in the initiating-coverage skill. The skill belongs to the equity-research vertical plugin of Anthropic's GitHub repository anthropics/financial-services. The template holds every chart, graph and table to the strict figure numbering conventions of professional equity research, so tables get the same inspection as charts.

**Figures**

- Does each chart or table have a number, and does the sequence run Figure 1, Figure 2, Figure 3 and onward through the whole report without restarting?
- Is there a descriptive title on every figure?
- Does a source line, the credit for the figure's data, appear on every figure, and is it always at the bottom?
- Where the standard credit applies, does it read "Source: Company data, [Firm Name] estimates." with the firm's name filled in?
- For a table with multiple data sources, does the line follow the pattern "Source: Company filings, FactSet, [Firm Name] estimates."?

**Subsections in the table of contents**

Three main sections of the report carry subsections on the contents page.

- Company Overview should list four: Business Description & History, Management & Ownership, Products & Technology, and Customers & Go-to-Market.
- Financial Analysis & Performance should list two: Historical Performance and Financial Projections.
- Industry Overview & Competitive Landscape should list three: Market Size & TAM (total addressable market), Competitive Analysis and Industry Trends.

The README of anthropics/financial-services says that every output is staged for human sign-off and that users are responsible for verifying outputs.